While writing a rollout checklist for a university's research computing group, an administrator reaches three smaller switches and needs to know whether they matter for people working in a shell. All three are on the **Capabilities** page under **Organization settings > Desktop 3P** in the Enterprise Admin Console, and Claude Code in the terminal follows each one. **Enable tool search** concerns connections through a gateway: there, Claude Code uses MCP tool search unless the switch is off, and this requires Claude Code 2.1.359 or later. **Skip WebFetch domain check** makes Claude Code skip the domain safety check. **Disable bundled skills and workflows** turns off the bundled skills and workflows. Only the first of the three lists a minimum Claude Code version.